The "Your own CA" option for a Claude Enterprise MCP tunnel produces a certificate authority (CA) that lasts 5 years. That lifetime comes from `-days 1825` in the `openssl req -x509` command that creates it. You are the one who replaces the CA, and the replacement must happen more than 90 days before it expires.